**Q: When a tool confuses the model, my first instinct is to rename it. Was naming the problem with the calculator in Anthropic's tool evaluation cookbook?**

Naming was not the problem there. In the Claude Cookbook "Tool evaluation" sample report (September 2025; the recipe's Python agent loop sets the model to `claude-sonnet-4-6`), agents judged the tool name "calculator" clear and descriptive. They also found its single `expression` parameter intuitive. Their criticism was that the parameter lacked documentation of its syntax requirements and limitations. The mortgage task's feedback called it "clear but lacks description about syntax requirements or limitations", and the photon energy task's feedback said a brief description of acceptable syntax would help. The recipe's evaluation prompt asks agents to comment on tool names and on input parameters as separate points.